Tracing on, `traceparent` propagation on, metadata only, and 750000 for `max_content_bytes`: these are the OpenTelemetry settings that the `anthropic` Python SDK (tracing is in beta) reports for a client built without any tracing arguments. Propagation refers to sending the `traceparent` header, which carries the trace ID and span ID, on each Claude request. Constructor arguments and `ANTHROPIC_OPEN_TELEMETRY*` variables feed into the result, so check your own client through `client.open_telemetry`.

```python
client = anthropic.Anthropic()
client.open_telemetry
# {'propagation': True,
#  'traces': {'enabled': True,
#   'content_mode': 'metadata_only',
#   'max_content_bytes': 750000}}
```